# Run review: a model comparison that could not be trusted

This illustrative review concerns a team comparing two Claude models with an eval runner based on the `/claude-api build-eval` layout. In that layout a run writes `results.jsonl` with one object per case, a `traces/<id>_rep<k>.json` conversation file for every case and repetition (rep), and an `errors.jsonl` sidecar for attempts that never reached a scorable output. The team's runner skipped the sidecar, and two defects followed.

**Defect 1: crashes scored as zeros.** When a tool raised an exception, the runner wrote a zero-grade row to `results.jsonl`. That row occupied the `(case, rep)` key, so every resume treated the case as finished and never retried it. The mean also dropped, blaming the model for a plumbing fault.

*Fix:* such attempts go only to `errors.jsonl`, one line per failed attempt. That covers API errors remaining after retries, tool exceptions, the wall-clock ceiling firing, grader crashes and served-model mismatches. Each line states the failure class and retry count, and adds `model` and `usage` if the call completed. The report then prints each variant's error count beside its case count.

**Defect 2: `model` copied from config.** Every row named the model the team had requested, so a substitution would have been invisible. A provider fallback or capacity reroute can serve a different model, and that invalidates the comparison.

*Fix:* the runner takes `model` from the API response and fails the attempt loudly on any difference from the request, apart from documented alias-to-snapshot resolution. The failed attempt lands in `errors.jsonl` as a served-model mismatch.

**Remaining risk.** A silent fallback may leave no trace in the response fields. Where the provider exposes usage or billing records, the team now compares its aggregate numbers against them.